**Why a pull request merged before anyone signed off**

Priya maintains a payments service on GitHub. A new status line on her team's pull requests says who still has to approve, yet a colleague merged one this morning with nobody's sign-off. She assumed the line would stop him.

That line is the Claude Approvals check. Claude Approvals adds it to the GitHub pull requests that it evaluates, and the check reports who has to approve each one, following a policy, which is a file in the repository. Reporting and blocking are separate things. The check blocks a merge only where you make it a required check in GitHub, and the repository's branch rules decide what merges.

To have it hold merges back, Priya makes **Claude Approvals** a required check in GitHub. She also enforces the policy, because a policy in observe mode still allows merges without human review.